**Task tools: `TaskCreate`, `TaskUpdate`, `TaskGet`, `TaskList`**

`TaskCreate`, `TaskUpdate`, `TaskGet` and `TaskList` are the Task tools, which headless and SDK sessions use in place of `TodoWrite`. Version 0.3.142 of the Claude Agent SDK for TypeScript made that switch as a breaking change, after version 0.2.136 had deprecated `TodoWrite`. Code that consumes these tools needs a different approach to state: it should accumulate tasks by task ID instead of replacing a snapshot list.